A nurse educator finds an add-on for Claude Desktop that would help her prepare training material, but it won't run under her work account, and she files a help-desk ticket.

The add-on is a desktop extension, one of the features that connect Claude to other tools. Her hospital's Claude Enterprise organization has the HIPAA configuration applied, which brings local Claude Code and Cowork under its Business Associate Agreement (BAA) with Anthropic. Desktop extensions are off until an Owner adds each one to the Desktop extension allowlist in Organization settings > Connectors, so the ticket needs to reach an Owner and name the extension.

Being on the allowlist doesn't bring coverage. The BAA doesn't cover desktop extensions even after they are allowed, so she must keep protected health information (PHI) out of the extension.